At lunchtime, a print-magazine editor walks away from a prompt asking whether the layout agent may overwrite a file. Until she returns, the Rust console shows nothing at all from the agent. The cause is in the loop that reads the Claude Managed Agents (beta) event stream:

```rust
Event::AgentToolUse(call) if call.evaluated_permission == Some(Permission::Ask) => {
    confirm(&call.id, approve(&call.name, &call.input)).await?;
}
```

Here `approve` is the app's own function that asks the editor, and `confirm` sends her decision to the session. Both run inside the loop, so `stream.try_next()` is not called again until she answers. A loop of this simple kind answers one call at a time, and a slow custom tool (one the app executes itself) stalls it the same way. Moving such work into `tokio::spawn`, or `spawn_blocking` for blocking code, keeps the loop reading.